# Troubleshooting an AI Policy Drafted by Claude

These entries apply to a nonprofit that has used Claude to write an AI usage policy and finds gaps on review.

**The draft mentions HIPAA, but you don't know whether it fits local law.** The policy addresses common considerations such as HIPAA for health information, yet legal compliance varies significantly from place to place. Ask Claude to look into the rules for your state or country: "What AI-related regulations apply to nonprofits in [your state/region]?" Then have legal counsel review the policy against your jurisdiction's requirements before the board adopts it.

**The draft shows little awareness of sector practice.** Check whether web search was enabled. It is optional, but it helps Claude gather nonprofit AI governance best practices, common policy frameworks and sector-specific considerations ahead of drafting.

**A risk particular to your organization gets thin treatment.** The first version is a foundation, and you know risks that are unique to your work. Ask Claude to strengthen the weak part directly, with requests such as:

- "Add more detail about volunteer use of AI tools"
- "Expand the section on handling images of minors"
- "Include specific language about our advocacy work and AI-generated content."

**Staff find the full document hard to act on.** Different roles need different levels of detail, so request condensed versions. Two sample prompts are "Create a one-page summary for program staff focused on beneficiary data protection" and "Draft guidelines for development team covering donor communications and prospect research."